**Two requests to grant only the new `acme/api`**

A team renamed `acme/api` to `acme/api-v1` and created another repository called `acme/api`. Their Claude Tag Bundle still has write access to the original. To end up with only the new one, send these bodies in order:

```json
{"repositories": ["acme/api", "acme/api-v1"]}
```

```json
{"repositories": ["acme/api"]}
```

The first grants both repositories, and the second keeps only the new one. Skipping the first returns `repository_renamed`, while `["acme/api-v1"]` alone changes nothing. Both bodies go to Update Bundle Repositories in the beta Claude Tag API (Claude Enterprise organizations only).